Remote participants in a Zoom Video SDK for Web session start and stop video, and the app's page has to follow. A start is handled by calling `stream.attachVideo(userId, quality)` and appending the element to that user's container. A stop is handled by calling `stream.detachVideo(userId)` and clearing the container. The Zoom plugin for Claude drives both from one listener registered with `client.on()`, reading `action` (`'Start'` or `'Stop'`) and `userId` from the payload of the `peer-video-state-change` event.

```javascript
client.on('peer-video-state-change', async (payload) => {
  const { action, userId } = payload;
  // 'Start': attachVideo and append; 'Stop': detachVideo and clear
});
```